Someone who asks Claude to research a person and offers only a GitHub, LinkedIn or Twitter/X handle has not given enough to find that person's record in Common Room. Claude's next move in that case is to request either an email address or a name together with a company. The reason, as the Common Room plugin's contact-research skill puts it, is that "No Contact filter takes a handle."